**`user_profile_id` cannot be changed silently**

`user_profile_id` is an optional field, and the Access Transparency transparency log (beta, Claude Compliance API) exposes tampering with optional fields. When one is deleted from a served event, added to it, or given a different value, the event fails verification. The outcome is the same whichever leaf, meaning the logged entry for the event, the log holds. One condition applies: the verifier must be one that rebuilds a leaf version containing the field, which for `user_profile_id` is version `0x02`.